**Our parent organization has Enterprise, Team and Console organizations under it. Can I read members' saved Claude instructions for all of them?**

Only for the Claude Enterprise ones. The Compliance API endpoint `GET /v1/compliance/organizations/{org_uuid}/user_preferences` returns the instructions that current members of one organization saved for Claude. It is in beta and available only for Claude Enterprise organizations, which List organizations marks with an `organization_type` of `claude_enterprise`.

```bash
curl --fail-with-body -sS \
  "https://api.anthropic.com/v1/compliance/organizations/91012d09-e48b-438e-a489-1bebfd8fa6f9/user_preferences" \
  -H "x-api-key: $ANTHROPIC_COMPLIANCE_ACCESS_KEY" \
  -H "anthropic-version: 2026-10-21"
```

Check your scopes before running it. The call requires `read:compliance_user_data`, not `read:compliance_org_data`, and a Compliance Access Key lacking `read:compliance_user_data` gets 403 Forbidden. Some members' instructions are withheld, and those members are left out of the default list.